Proving to Anthropic that a cloud account used for Claude belongs to you relies on a short setup that nobody but an administrator of the account is able to run. The process has three parts: submitting the account's ID, having an admin run the setup in the cloud, and a check of the result. Both the ID entry and the check happen in the Verification Portal, the place for requesting Anthropic's programs, which then shows the account as Linked.